The launch-your-agent skill, Anthropic's Claude Code skill for building on Claude Managed Agents, defines two styles of mock connector, meaning a visible stand-in for a service that can't be wired yet. The first is the outbox mock, which is the default and works unattended and on deployments. The second is the custom-tool mock, meant for when the founder wants to feel the interaction live.